Landlock is a kernel feature that the OpenShell quickstart for Claude Managed Agents needs on Linux hosts. Nothing in the quickstart tests for it up front. Because `policy.yaml` sets `hard_requirement`, the NVIDIA OpenShell sandbox refuses to start when the first session runs on a kernel that cannot enforce Landlock. The fix is a kernel with Landlock on. Switching the setting to `best_effort` is the wrong response, since that starts the sandbox with no filesystem rules at all.